# Timeline: a long refactoring run on Claude Haiku 4.5

This walk-through follows a coding agent whose task needs more than one context window. Its harness, the program that runs the agent loop, compacts context automatically and gives Claude the memory tool.

**Start.** The system prompt describes the harness. Without that description, Claude might bring its work to a close as the context limit approaches. The wording comes from Anthropic's sample prompt:

```text
Your context window will be automatically compacted as it approaches its limit, allowing
you to continue working indefinitely from where you left off.
```

The same sample tells Claude to save its progress and state to memory before the window refreshes.

**Middle of the first window.** Claude advances a few modules at a time. Claude's latest models stay oriented on long-horizon tasks this way, through incremental progress on a few things rather than an attempt at everything at once.

**Near the limit.** Claude Haiku 4.5 has context awareness: it tracks how much of its context window (its "token budget") is left and manages tasks against that space. The memory tool pairs well with this ability during a transition, so Claude writes its state there. The only other model with context awareness is Claude Sonnet 4.5, which is retired on Anthropic-operated platforms, while partner-operated platforms keep their own retirement schedules.

**Next window.** Claude picks up from the saved state and continues.

**Finish.** The prompt closes with "Before you finish, verify your answer against" the project's tests, a self-check that reliably catches errors, especially in code and math. If the team later runs this agent on Claude Opus 5, that line should go, since Claude Opus 5 verifies well by itself and the instruction can trigger over-verification, adding tokens and latency.